Google Sheets Skills - Automations.app, a Claude marketplace plugin made by Automations.app, has the developer tier Verified. The marketplace explains the label this way: "Verified plugins come from developers whose identity Anthropic has verified." The tier is therefore a statement about who the developer is, and for this plugin of 12 Google Sheets skills that developer is Automations.app.